`command-center.md` is a shared file in Claude for Manufacturing, a plugin of skills for plant work kept in the `anthropics/claude-plugins-official` repository under `plugins/claude-for-manufacturing/shared/`. It defines the shape of a command-center page, which is the Sales, Quality, Operations or Supply Chain page that a run feeds. Every chain in the plugin (Chain 1 through Chain 5) carries a `Command center:` line naming its page. The definition is written once so that five skills do not each invent their own.